An organization that handles protected health information (PHI) and calls Claude through Microsoft Foundry might assume it needs legacy zero data retention (Legacy ZDR) on top of a health-specific arrangement. It doesn't. Of those two, only one is called for when PHI is involved, and that arrangement is HIPAA readiness, which comes with its own prerequisites and exclusions.